"Open" and "waits on you" are two terms for tool calls in Claude Managed Agents sessions with async tools (beta, select models). A call is open for as long as it has no result. A call waits on you while it needs a confirmation or a result from your application. In a self-hosted sandbox, the second term also covers a call that needs a confirmation or a result from your worker.